Trajectory grading judges a multi-turn conversation with a Claude app as a whole. It is one of three choices for an eval with conversational inputs; the others are grading only the final response and grading each assistant turn independently. The default is to grade the conversation's outcome. Per-turn scoring is reserved for cases where it is explicitly wanted, since a reply can look fine alone and be scored "good" while resting on an earlier wrong turn.